**Choosing a Zoom Workforce Management endpoint by task**

This guide matches tasks to operations of the Zoom Workforce Management API, as listed in the endpoint reference of the Zoom plugin in Anthropic's knowledge-work-plugins repository. Names in parentheses are operation IDs.

**Reading forecasts.** When a list of forecasts is wanted, call `GET /workforce-management/forecasts` (`Listforecasts`). When the goal is a forecast for one scheduling group, call `GET /workforce-management/forecasts/{forecastId}/scheduling-groups/{schedulingGroupId}` (`Getforecastofschedulinggroup`).

**Handling historical queue metrics.** Uploading them takes `POST /workforce-management/imports/historical-queue-metrics` (`Uploadhistoricalqueuemetrics`). Fetching an import's metadata takes `GET /workforce-management/imports/{importId}/historical-queue-metrics`, whose operation ID the reference spells `Viewhistoricalqueuemetricimoprtmeta`.

**Working with organizational groups.** The path depends on whether one existing group is the target. Without a group ID, use `/workforce-management/organizational-groups`, where GET gets multiple groups (`getMultipleOrganizationalGroups`) and POST creates a group (`createOrganizationalGroup`). For a single group, use `/workforce-management/organizational-groups/{organizationalGroupId}` with GET to retrieve it (`getOrganizationalGroup`), PATCH to update it (`updateOrganizationalGroup`) or DELETE to delete it (`deleteOrganizationalGroup`).

**Checking adherence.** Agents' adherence data comes from `GET /workforce-management/reports/adherence/agents` (`listAdherenceAgents`), one of the two Reports endpoints.

**Listing schedule agents.** Two separate endpoints share the summary "List all schedule agents". One is the other Reports endpoint, `GET /workforce-management/reports/schedules/agents` (`listScheduleAgents`). The second is `GET /workforce-management/schedules/agents` (`listSchedules`), the only endpoint under the Schedules tag.